Correct facts and a fitting answer are scored separately when evaluating a Claude support chatbot. Consider a customer who asks about collision coverage and receives a flawless list of business hours. Those hours match what Claude was given in context, which satisfies the metric with a 100 percent target, response accuracy. The reply does not address the customer's specific question, though, so it scores poorly on the metric that targets 90 percent or above and can be graded by an LLM at scale, response relevance.